An assistant built on Claude Opus 4.6 might rewrite its `system` prompt when the user moves to a new task. On Claude Opus 5.6 that rewrite can fail the prefix check, which rejects changes ahead of a returned thinking block. The replacement leaves the prompt alone, adds the instructions at the end, and keeps prompt cache hits: a message with `role: "system"`, available on supported platforms. It can't be adopted early, since Claude Opus 4.6 doesn't support it, and neither do Claude Opus 4.7, 4.5, 4.1 or Claude Sonnet 5.